A developer building a contract-drafting assistant notices that users stare at an empty chat bubble while Claude works through a hard clause. Some assume the app has frozen and reload the page. The developer wants one short line on screen that says what is happening.

Thinking titles, a beta feature of the Claude Messages API, fit this need. A thinking title is a brief status line that names what Claude is working on, such as "Outlining the bulk copy and change capture step." Titles stream while the thinking is under way, so the interface can show progress through a long stretch of reasoning.

To turn them on, the developer streams the request, sets `thinking.display` to `"titles"`, and sends the beta header `thinking-display-titles-2026-12-01`. The app can then put the newest title inside the waiting bubble.